**Q: On paper, what do I give up or gain by choosing Claude Opus 5.6 over Claude Mythos 5.2?**

Four listed specs are identical: a 1M-token context window, 128K max output, a Moderate latency rating and adaptive thinking that is always on. Price differs by a factor of two, with Claude Opus 5.6 at $4 input and $20 output per million tokens against $8 and $40 for Claude Mythos 5.2. Opus also has the later reliable knowledge cutoff, October 2026 compared with June 2026. Default effort on the Claude API is `medium` for Opus 5.6 and `high` for Mythos 5.2. Keep in mind that Claude Mythos 5.2 requires an organization verified through Anthropic's verification programs.